**Q: How do I get rid of a Claude Code plugin that survives an uninstall on Windows? Do I need to change the scope?**

Keep the scope the same. At project or local scope, the cause is a second install record whose folder path is spelled differently. Repeat the identical uninstall, with the same `--scope`, from the same folder. The second run finds no record under its own spelling of the path and removes the one under the other spelling. For a project-scope install:

```shell
claude plugin uninstall <name>@<marketplace> --scope project
claude plugin list --json
```

The list command confirms that the row is gone. On versions before v2.1.295, the second run fails with `Plugin "<name>" is not installed in project scope`. If you're on one of those, run `claude update` first and then uninstall again.